Three machines carried Claude's requests to a veterinary clinic chain's appointment tools, and all three shared one credential. Someone pasted it into a team chat, an admin cancelled it, and now every machine is cut off.

The clinic uses an MCP tunnel in Claude Enterprise, and the cancelled credential is a connect token. Any cluster or host that uses a revoked connect token stays disconnected until it gets a new one. Recovery is split between two people. An Owner (Owner or Primary Owner) opens the tunnel's page from **Organization settings > Tunnels** in claude.ai and, under **Connect tokens**, creates a token for each cluster or host that used the leaked one. Here that means three tokens. The Owner sends them through the organization's secrets manager, and the engineer who runs the tunnel stack deploys each one.